How many backup models can a tabletop horror-campaign generator line up, and must they come from an approved set? Its developer has six candidates for scenes that Claude declines, and a tight hobby budget.

With the client-side refusal fallback middleware (beta), all six can go in. The middleware retries a response with `stop_reason: "refusal"` on the entries of its fallback list, in order. That list has no length limit and can name any model.

Cost is where the choice matters. Claude Platform defines a set of permitted fallback models, and a model outside that set still answers, but at its normal price and with no credit. The developer should check each of the six against the permitted fallback models and expect ordinary billing whenever an entry outside the set handles a retry.